A data engineer at a brewery has written the settings that tell Claude's requests which internal server to go to. She is unsure where the file belongs on the host and how the container finds its certificates.

She is deploying MCP Tunnels (private beta) with Docker Compose. The MCP Gateway, provided by Anthropic, terminates the inner TLS layer and routes requests to MCP servers in her private network. The reference `docker-compose.yaml` gives the `mcp-gateway` service two read-only mounts; other settings are omitted here:

```yaml
mcp-gateway:
  image: us-docker.pkg.dev/anthropic-public-registry/images/mcp-gateway@sha256:62ddf0897778c80997ca789189a8a0bd63df241659d661ff9d5b0e06b5ee1dcd
  volumes:
    - ./config/mcp-gateway.yaml:/etc/mcp-gateway/config.yaml:ro
    - ./tunnel-data:/data:ro
```

She saves her settings as `./config/mcp-gateway.yaml`, which appears in the container at `/etc/mcp-gateway/config.yaml`. The `./tunnel-data` folder, filled during provisioning, appears at `/data`, so her config refers to the certificate and key as `/data/tls.crt` and `/data/tls.key`.